Mei edits audio on a MacBook and asked Claude to work the controls of her recording software. She flipped the switch in Claude Desktop's settings, but Claude still can't see or click anything. On macOS, the **Enable computer use** toggle, which lets Claude control the screen from the Code tab, has no effect until two system permissions are granted.

Accessibility is the permission that lets Claude click, type, and scroll. Screen Recording is the one that lets Claude see what is on the screen. Each permission Mei hasn't granted has an **Open System Settings** button beside it, so she clicks that button and allows the permission. On macOS 27.3 or later, Accessibility is allowed by adding Claude under **System & App Protection Override** in System Settings. Computer use needs macOS 14 or later and a Pro, Max, or Ultra plan, or the public beta on Team and Enterprise.